Claude's thinking and text together count toward `max_tokens` on the Claude API, so a hard request can stop before any answer appears. If your code appends that partial assistant message and sends the conversation with nothing after it, the request ends on a thinking block and gets rejected. Drop the partial message and retry with a larger `max_tokens`, or follow it with a `user` message. The 400 error says "The final block in an assistant message cannot be `thinking`."